**Q: Which errors should I handle when listing a role's permissions, and where is the code in the response?**

Read `error.details.error_code` in the response body. The Claude API's List RBAC Role Permissions endpoint (`GET /v1/organizations/rbac_roles/{rbac_role_id}/permissions`) has three specific codes:

| `error.details.error_code` | HTTP status |
|---|---|
| `organization_type_not_supported` | 400 |
| `parent_organization_required` | 400 |
| `rbac_role_not_found` | 404 |

`rbac_role_not_found` means that no RBAC Role with the ID given in `rbac_role_id` was found. Two of the codes share status 400, so use the error code to tell them apart. The endpoint can also return the Claude API's general HTTP errors, so include a fallback branch. The RBAC Roles API is available to Claude Enterprise organizations only.